What must a platform do before it can take in traces of Messages API requests, tool uses and Managed Agents sessions? It must accept the OpenTelemetry Protocol, abbreviated OTLP. Being one of Anthropic's 19 named partners is not the condition for receiving OpenTelemetry traces from the Claude API or the Anthropic SDK. The partners illustrate the kind of platform that works, and the set of possible destinations is open to any platform with OTLP support.